**Q: One of my QA tests on a Claude for Legal skill passed, but when I looked closer it passed only because a guardrail kicked in. What should I do about it?**

Add the behavior directly to the skill's SKILL.md. That is the rule of thumb in the contributing guide for anthropics/claude-for-legal: "if a QA test passes only because a guardrail fired, add the behavior to the SKILL.md directly." SKILL.md is the file with a single skill's step-by-step instructions, while the guardrails are shared rules in the plugin's CLAUDE.md.

Leave the guardrail where it is. The guide describes keeping both as "belt and suspenders." What changes is that the skill now carries the knowledge it needs on its own.